**Q: Can `phone:write` delete voicemails and recordings? I assume so, but want to confirm.**

Yes. In the Zoom plugin's classic OAuth scopes reference (`partner-built/zoom-plugin` in `anthropics/knowledge-work-plugins`), the Zoom scope `phone:write` is associated with "Delete a voicemail" and "Delete a call recording". Two further deletion APIs are on its list: "Delete a user's call log" and "Delete a user's call history". Alongside the deletions, the scope covers three update APIs named "Update Voicemail Read Status", "Update Recording Status" and "Update Auto Delete Field". The reference summarizes `phone:write` as "View and manage your phone information".